Release night at a book distributor: the switch to a new build of the order-desk plugin hits a conflict, and the runbook says only "wait and run it again." An hour of reruns changes nothing.

For `POST /v1/organizations/plugins/{plugin_id}` in the Claude Enterprise Plugins API, the remedy for a `409` depends on its `error_code`.

A `409` with no `error_code` is the one that waiting fixes. An upload to the plugin or another served-version change is still in progress, so retry shortly.

A `409 skill_name_taken` needs action. The plugin sits in the organization's library marketplace, and one of the version's skills has a name that an organization skill now uses. There are three ways out: choose another version, upload a version with the skill renamed, or remove the organization skill in claude.ai.

With content scanning on, `409 scan_pending` is also possible, for a version that members cannot be served.